**Q: Claude Fable 5 works fine for me in Claude Code, and we have a BAA, so I assume I can use it on files with patient data?**

Don't assume that. Being able to use a Covered Model such as Claude Fable 5 doesn't show that Anthropic's Business Associate Agreement (BAA) applies. Claude Code with standard retention can access Covered Models yet is not covered by the BAA in these two setups:

- Claude Enterprise without the HIPAA configuration applied to Claude Code (local mode) and Cowork (local mode).
- A first-party (1P) API organization.

In either one, don't submit protected health information (PHI). The setup that gives Claude Code both BAA coverage and Covered Models is a HIPAA-ready Enterprise plan with the HIPAA configuration applied to both products and zero data retention off for Claude Code.